The Extensions menu in Google Docs, Sheets, and Slides is where Claude for Google Workspace (beta) is opened. Extensions appear only in files opened after the install, so if Claude is absent, reload the file first. If it is still missing, check that you are signed in to Google with the account Claude was installed for. After that, ask your Google Workspace admin to confirm that Claude is installed or allowlisted for you. To find the menu item quickly, press Alt+/ (Option+/ on Mac) and type "Claude".